The head of alliances at a consulting firm wants his company to reach the highest level among the firms that work with Anthropic, and he needs to tell his board how many trained staff that would take. The level he means is Global Premier Partner, the top tier of the Claude Partner Network. According to Anthropic's October 21, 2026 announcement about HCLTech, that tier requires 1,000 certified practitioners. The figure counts certified people, so the firm's total headcount alone would not satisfy it. HCLTech, a global technology company with more than 230,000 people, became a Global Premier Partner with that announcement. For planning, he can compare his own number of certified practitioners with the 1,000 that the tier required as of that date.